Tendai leads a small product team and wants their internal assistant to show a clickable panel in the chat instead of a wall of text. Before assigning the work, she asks whether the technology behind it is finished or still moving.

The fit is MCP Apps, the extension to the Model Context Protocol (MCP) for building interactive UI applications, which combines MCP tools and MCP resources. Her answer on maturity is that MCP Apps is under active development. Her team can build with it today: Claude on the web and Claude Desktop support MCP Apps, and the work requires Node.js 20 or higher. If the team hits a problem or has an improvement in mind, the place to report it is the issue tracker at https://github.com/modelcontextprotocol/ext-apps/issues.